**Reviewer on my PR says our Agent Skill bundles too much and will blow up Claude's context. It has lots of examples and a large dataset. Is he right?**

Not on context grounds. Files in an Agent Skill cost zero tokens until Claude accesses them, so there is no practical limit on bundled content. Dozens of reference files, large datasets, comprehensive API documentation and extensive examples can all sit in the directory without a context penalty while unused.

Claude reads only what each task needs. If a question calls for the sales schema alone, that is the one reference file it loads, and everything else stays on the filesystem. Your reviewer's concern applies to files that actually get read, since a reference file's contents do enter the context window at that moment.